**Q: Emergency addresses and location tracking in Zoom Phone: which read scope?**

Use `phone:read:admin`, the classic OAuth scope described as "View all users' phone information". The Zoom plugin's Classic OAuth Scopes reference, in Anthropic's knowledge-work-plugins repository, associates it with listing emergency addresses and emergency service locations and getting their details. It also names List default emergency address users and List nomadic emergency services users. The location APIs under the scope are List tracked locations, List real time location for users, List real time location for IP phones, List detectable personal location users and List users permission for location sharing.